The report says a line of work gloves is well stocked, yet a farm store clerk keeps turning away customers who want one size while another size piles up.

The inventory-planner skill in Anthropic's small-business plugin explains how this happens. A product that sells well in one size and never in another looks healthy in aggregate. The good size stocks out, the bad size accumulates, and the product-level number shows neither. The skill therefore tells Claude to compute velocity, meaning units sold per day, for each variant, such as each size, rather than for the product as a whole.

Its illustration is a 20x25 filter that looks healthy at 4.1 per day with 38 on hand. Split by variant, the 1-inch runs out in four days while the 4-inch has nine months of cover: two different problems in one product line.